The SEC Filings Data Extraction Reference, part of the 3-statement-model skill in the model-builder plugin of Anthropic's anthropics/financial-services repository, sets out six steps for populating a model template with public company data. They run in this order: locate the filing, identify the filing currency, navigate to the financial statements, map filing line items to model line items, extract supporting detail from the notes, and meet the historical data requirements.